`external_user_details.country` on a Claude API user profile gives the country of the entity that the profile represents, as the platform determines it. It is not the platform's own country. The value is an ISO 3166-1 alpha-2 code in upper case, for example `US`. The API checks only the form of the value, which must be two uppercase ASCII letters matching `^[A-Z]{2}$`.

```json
{ "external_user_details": { "country": "US" } }
```